**Nine tools for gates, experiments and dynamic configs**

Three Statsig resource types each get a matching trio of tools in Claude. For dynamic configs the names are `dynamic_config_create`, `dynamic_config_read` and `dynamic_config_update`. Experiments have `experiment_create`, `experiment_read` and `experiment_update`, while gates have `gate_create`, `gate_read` and `gate_update`. All nine appear in the tool list of the Statsig connector on the Claude marketplace, where availability varies with a user's access and the project's configuration.